The manager of a small design studio is deciding whether to connect a timestamping service to the team's AI agent. First he wants a full list of the actions that the agent would gain.

The spArxx.io connector in the Claude marketplace exposes six tools:

```
create_timestamp
get_balance
get_evidence
get_pricing
list_evidence
verify_certificate
```

They are delivered over MCP, the open standard Claude uses for secure, authenticated tool access, and spArxx.io says timestamping works through Claude or any MCP-enabled AI agent. spArxx.io summarizes what the connector allows as registering timestamps, checking a balance, retrieving receipts and verifying blockchain anchors, all mid-conversation. Each timestamp anchors to the Polygon blockchain.

The manager should note one condition. Connecting gives the AI access to these six tools, while a human still provisions the account behind the connection.